SEP-1686, the Model Context Protocol (MCP) tasks proposal created on 2025-10-20, is preserved as a historical record. It documents the experimental tasks feature that shipped in the `2025-11-25` MCP specification. Changes made to the protocol after the proposal was finalized do not appear in it. Anyone who needs authoritative requirements for tasks should read the current MCP specification and its changelog rather than SEP-1686.